Mid-tournament, an online chess league wants its volunteer moderators unable to alter the places where its game-analysis agent runs. A first attempt denied `aws-external-anthropic:Delete*` plus creation and editing, and the organizer assumed the job was done.

Two gaps remain on Claude Platform on AWS. A deny on `Delete*` does not block `ArchiveEnvironment`, and `ProcessEnvironmentWork`, the action for handling environment work items, is matched by none of `Create*`, `Update*`, `Delete*` or `Archive*`. Closing every write route under `/v1/environments` requires denying five AWS IAM actions:

```text
aws-external-anthropic:CreateEnvironment
aws-external-anthropic:UpdateEnvironment
aws-external-anthropic:ArchiveEnvironment
aws-external-anthropic:DeleteEnvironment
aws-external-anthropic:ProcessEnvironmentWork
```

Applied to the moderators' role, this list leaves no environment write route available to them.